Code comments in a stargazing app point to Claude documentation on three different domains, depending on who wrote them and when. A contributor wants to standardize them and needs to know which one is the newest.

The answer is platform.claude.com/docs. Anthropic's developer documentation moved twice in 2025:

- On September 16, 2025, Anthropic Docs at docs.anthropic.com became Claude Docs at docs.claude.com.
- On November 19, 2025, a new documentation platform launched at platform.claude.com/docs, and docs.claude.com was set to redirect there.

The second move placed the documentation side by side with the Claude Console, which lives at platform.claude.com, to give developers a unified experience. For the stargazing app, comments citing docs.anthropic.com use the oldest name, those citing docs.claude.com use the intermediate one, and all of them can be rewritten to point at platform.claude.com/docs.